**Q: I want Zoom meeting events pushed to my server over a WebSocket. What do I have to set up before I write any code?**

The Zoom plugin's guide "Retrieve Meeting Details and Subscribe to Events" (in `partner-built/zoom-plugin` of the `anthropics/knowledge-work-plugins` repository) covers this as Pattern 2, REST API + WebSockets. It begins with a one-time setup phase in the Zoom Marketplace portal. First, create a Server-to-Server OAuth app. Next, configure a WebSocket Event Subscription and choose the events you want, such as `meeting.started` and `meeting.ended`. Finally, get the subscription ID. Your runtime code later puts that ID in the connection URL, which starts `wss://ws.zoom.us/ws?subscriptionId=...`.